Last week a property manager added a vendor's skill for drafting tenant notices to Claude. It keeps applying a stern template to friendly reminders, which he never wanted, and he asks his admin why the upload check let it through.

The check worked as designed. Skill and plugin scanning, available on Enterprise plans in Claude, Claude Cowork, and Enterprise plugin marketplaces, looks for third-party skills and plugins built to misuse their access. A skill that does something the user didn't intend, without being malicious, falls outside what the scan catches. The notice skill is poorly matched to his needs but isn't hostile, so a pass result was possible.

Spotting that sort of mismatch is left to the people who choose the skill. If he edits it, the edited version is scanned, again for malicious content only. Scanning doesn't run for organizations with customer-managed encryption keys, zero data retention, or HIPAA configurations.